An IT operations lead has a conversation open with his incident agent and would like it to pick up the team's history without starting over. On Claude Managed Agents, that history lives in memory stores, and the `AGENTS.md` of Anthropic's "Ship Your First Managed Agent" workshop states the limit: "Memory stores attach when a session is created, not afterwards."

His open session therefore cannot gain a store partway through, and he needs a new session created with the stores attached. Part 3 of the workshop adds two kinds of memory: team history and the agent's own notebook. For that part, the coding agent adds the memory resources in `start_session()`, a function in `agent.py`. After Part 3 passes its check, a freshly started session is the place to try the memory.